**Is `!restart` safe to use whenever Claude goes quiet in a thread?**

*Experienced Claude Tag user here. I'd like to make it our first move for silent threads.*

Make it your last resort instead. Sending `@Claude !restart` in a thread archives the stuck session and starts a fresh one. The new session rereads the thread, so a follow-up message in that same thread gets an answer. The cost is that whatever the old session was midway through is abandoned, and it can't be resumed. A session that looks silent may still be working through a long task, which a restart would throw away. Opening a new thread and restating the request also works.